**`PATH_SEP` and `NULL_DEVICE` in the platform-aware command**

`PATH_SEP` and `NULL_DEVICE` are two variables that the platform-aware example in the command-development skill's marketplace-considerations reference (plugin-dev plugin) sets once it has detected the platform and stored it in `PLATFORM`. They hold the path separator and the null device:

```bash
if [ "$PLATFORM" = "Windows" ]; then
  # Windows-specific handling
  PATH_SEP="\\"
  NULL_DEVICE="NUL"
else
  # Unix-like handling
  PATH_SEP="/"
  NULL_DEVICE="/dev/null"
fi
```

On Windows the example Claude Code slash command uses `"\\"` and `NUL`. Every other value of `PLATFORM` takes the Unix-like branch, with `/` and `/dev/null`.